An identity administrator at a pharmaceutical company wants one bioinformatics team to try a new research tool without opening it to every employee.

How she enables Claude Science depends on her organization's plan. On a Team plan, an admin turns it on under admin settings → capabilities.

On an Enterprise plan, Anthropic's adoption roadmap gives three steps in order:

1. Create or edit a role that includes the Claude Science permission.
2. Assign that role to the pilot group.
3. Enable the capability.

Because the permission is attached to a role and assigned before the capability is enabled, access is scoped to the pilot from day one rather than org-wide. That Enterprise path matches her goal. On either plan, no user in the organization can download Claude Science or sign in until an admin has enabled it.